**Experienced with the input side of Claude API cost work, less so with the rest. What should my notes cover for output and timing when all I have is the code?**

For output, record two things: how long the visible responses are, and what `max_tokens` is set to in each request builder. For timing, ask about latency tolerance. Is a user waiting on every response, or could some of the work go to batch processing? A coding assistant answering a developer has someone waiting, while a weekly job summarizing closed tickets may not. Batch processing lowers cost without lowering output quality, but it adds latency, so mark which calls can tolerate the delay.